**Q: What does Jackie Bow think the next generation of security tools should do differently?**

Bow, technical lead for Anthropic's Detection Platform Engineering team, framed her view as the bitter lesson for security operations. The bitter lesson is the AI research observation that encoding human-specific reasoning into models consistently underperforms compared to giving models general capabilities and letting them find their own approaches. Applied to security, she said: "We spent years building systems that encoded how humans investigate. The next generation of tools should give models the capability to investigate and let them find better approaches than we would have prescribed." Her team built CLUE (Claude Looks Up Evidence), Anthropic's Claude-powered detection and response platform.